**Steps for waking a self-hosted worker from a webhook**

*New to Claude Managed Agents. I want my self-hosted sandbox to wake on demand. What's the sequence, start to finish?*

A self-hosted sandbox runs the agent's tools on your own infrastructure, fed by a work queue that Anthropic holds. Waking it by webhook takes four steps:

1. Register a webhook for the `session.status_run_started` event.
2. When a delivery arrives, verify it. The Python and TypeScript SDKs do this with `client.beta.webhooks.unwrap`.
3. Drain the queue with the work poller (`client.beta.environments.work.poller`), which means claiming items until none remain.
4. Give every claimed work item to `handle_item()` (`handleItem()` in TypeScript, `HandleItem()` in Go), which services one already-claimed item without polling.

Steps 3 and 4 belong in a background task, because a session run lasts longer than the webhook delivery timeout.